**Q: My understanding is that Common Room's roi-attribution skill counts the rep actions before it tries to attribute anything. Correct?**

Yes. The roi-attribution skill in the partner-built Common Room plugin has Claude size the slice first, the slice being the set of rep actions under study. The call goes to `commonroom_query_analytics` with `metrics: ["actions"]` and no `groupBy`.

That call carries the slice's own filters:

- `personaIds` or `memberIds`, one of which every analytics call needs
- `segmentIds` when the question concerns a play, since a play is a segment
- `repMetrics`, to pick the action types
- `repMetrics: ["recordsAddedToSep"]` together with `sepDestinations` when limiting the slice to particular destinations

The count shows whether the slice fits the action-first domain match, which handles up to about 150 actions.